Having initial models in production, for example predictive analytics or image analysis, signals middle-level AI experience. It is more than using exploratory tools alone and less than deploying multiple AI applications across the development lifecycle. Governance has a parallel path: an organization may lack formal data governance for AI inputs, may be classifying data and applying basic access controls, or may have validated data sources, clear IP ownership and audit-ready provenance. The two paths are AI and ML maturity and validated data and IP governance, both scored in Anthropic's Life Sciences AI Adoption Index.